**If I sign in with the `ant` CLI, is the resulting token enough to invite a new admin, even when I'm working from home?**

It can be, subject to two conditions. The Admin API lets only some credentials manage admins in a Claude Console organization, where managing means inviting an admin, giving a member the admin role, or changing or removing an admin. An access token obtained by signing in with the `ant` CLI qualifies if you are an admin yourself.

Location matters when IP allowlisting is on: the token must then be used from an address on the list, so check whether your home address is included. A 400 error with no error code on such a request is the cue to recheck both conditions.